**Q: I only tweak my system prompt between turns and never touch the model's thinking blocks. That can't make a Claude Fable 5.2 request fail, can it?**

It can. On Claude Fable 5.2 and Claude Mythos 5.2, the API runs a prefix check on the thinking blocks you send back. It tests whether anything that comes before a block has changed since the model produced it. That covers three things: the `system` prompt, the `tools`, and every earlier message.

An edited `system` prompt therefore fails the check even when the thinking block itself is untouched. The request gets a 400 error, and the message says:

```
The block is bound to a different conversation
```